**`--no-post` is the ultrareview default**

`--no-post` describes how ultrareview, Claude Code's research preview cloud code review (`/code-review ultra`), behaves unless you say otherwise: the findings are not posted to the pull request. Claude Code publishes a PR comment only when you choose posting for that particular run. Each review gets its own decision, so opting in on one review doesn't make the next one post. Posting is available on Claude Code v2.1.227 or later, for pull requests on `github.com`.